The Enterprise Frontier Safeguards (EFS) terms, once accepted for this beta on Claude Models on Google Cloud (Anthropic managed), reach past the workspaces you intend to use. They turn on the Compliance API, which starts recording activity for your organization and for any other eligible organization linked to your Verification Portal profile. An organization linked after acceptance can get it as well. Acceptance also lets an Organization Admin turn off Anthropic Human Review.